**Tunnel token** is what a research preview MCP tunnel's page in claude.ai shows, instead of a banner or **Beta token**, when the organization doesn't have access to MCP tunnels. What you can do with it selects the leak response. If you can show its value, follow the steps for "This is a beta tunnel." If you can only rotate it, follow the steps for a **Beta token**.